An organization on Claude Enterprise can limit monthly usage for everyone combined, for each member of a group, or for one person. The monthly total for the whole organization is called the organization ceiling. A limit inherited by every member of a group is a group cap. A number set individually, higher or lower than the group's, is a per-member override. However generous a group cap or override may be, the organization ceiling still holds, because it is the widest of these three spend cap levels.